**Q: If I accept URL client IDs on my MCP server, doesn't that mean anyone with a website gets in? I only want a handful of clients I trust.**

No, the access policy stays with you. SEP-991, the Model Context Protocol (MCP) proposal created 2025-07-07, describes two postures for Client ID Metadata Documents, the mechanism where a `client_id` is an HTTPS URL pointing to JSON metadata. An open server can accept any HTTPS `client_id`, which gives maximum interoperability. A protected server can restrict access to trusted domains or to specific clients. Your goal matches the second posture, and SEP-991 calls it a common scenario for a server developer to want usage limited to a set of trusted clients. The SEP is a historical record, so take binding requirements from the current MCP specification.